A wind-farm operator keeps its turbine-maintenance tools on a subnet where the firewall denies all outgoing traffic by default. An engineer is about to deploy containers there so that technicians can query maintenance logs from claude.ai, and has to tell the network team what to change.

The deployment is the stack for a Claude Enterprise MCP tunnel, which connects claude.ai to a private Model Context Protocol (MCP) server. The stack needs outbound connections, so the network where it runs must permit them. One of its components, `tunnel-client`, connects out to Anthropic with a connect token and stays connected. Claude's requests then travel through the tunnel client to `mcp-proxy`, which matches each request's hostname to a route and passes it to the MCP server. The engineer's firewall request should cover the hostnames and ports in the tunnel's network requirements. The stack can also reach Anthropic through an HTTP forward proxy.